# Rollout checklist: Claude Opus 5.6 on more than one platform

Work through these items before switching traffic to Claude Opus 5.6.

**1. Set the model ID for each platform.**

| Platform | Model ID |
| :-- | :-- |
| Claude API | `claude-opus-5-6` |
| Claude Platform on AWS | `claude-opus-5-6` |
| Amazon Bedrock (bedrock-runtime) | `global.anthropic.claude-opus-5-6` |
| Claude Models on Google Cloud, Google managed or Anthropic managed | `claude-opus-5-6` |
| Microsoft Foundry | `claude-opus-5-6` |

The two AWS offerings differ: only Bedrock adds the `global.anthropic.` prefix.

**2. Pick the Foundry hosting option.** Microsoft Foundry serves Claude Opus 5.6 only with **Hosted on Anthropic** selected.

**3. Confirm data retention.** The model needs 30-day data retention, with an exception for organizations that are eligible to use it with zero data retention. The Claude API rejects a request that falls short of this rule with a 400 error. Anyone on zero data retention or on a cloud platform should read the model-specific data retention requirements first.

**4. Preview the breakage.** The `/claude-api` command takes plain-language requests. This one reports problems and leaves the code alone:

```text
/claude-api list what breaks moving to claude-opus-5-6. Don’t edit code.
```

**5. Migrate.** Once the report is reviewed, ask for the change itself:

```text
/claude-api migrate this project to claude-opus-5-6
```

**6. Record the lifecycle dates.** Claude Opus 5.6 came out on December 21, 2026, with the status Active (latest). Retirement will not happen before December 21, 2027. That date is the earliest possible one, so log it as a floor.